**Reply to an infrastructure lead about an agent for our render cluster**

Hi Tomasz,

Here are answers to your four questions about letting a Claude Managed Agents agent run commands on our render cluster.

You asked how much we would have to host. Our need is for tool calls to execute on our hardware, and self-hosted sandboxes cover exactly that, with Claude still running on Anthropic's side. The larger option, Self-hosted Claude Managed Agents, would make us responsible for the API, the agent loop and the storage in addition to the sandboxes.

On whether we must write the process that picks up work: prebuilt workers exist. They claim sessions from a self-hosted environment and carry out those sessions' tool calls. Your team writes Go, and the Go SDK includes one, as do the Python and TypeScript SDKs and the `ant` CLI.

Your third question was how to stop a risky action, such as cancelling render jobs through our custom tool. Permission policies control each call to the agent's tools, whether the tool is built in, comes from an MCP server or is custom. A call can go ahead, wait until we approve it, or be checked by the server. I suggest approval for cancellations.

Last, credentials. Where the agent needs an artist's own account on a third-party asset service, we register that credential once in a vault and give its ID when we create the session. Where the agent calls an OAuth-protected MCP server as itself, a workload authorization grant fits. It is a short-lived signed grant, so we keep no secret for that call.

Best,
Anjali